# Letting a script use a web Inspector login

After someone finishes OAuth in the web MCP Inspector, a script on that machine can call the same MCP server with the saved credentials. The CLI looks up the entry for `--server-url` and sends the token in an `Authorization: Bearer` header. A saved refresh token gets exercised beforehand, so the header carries a newly issued token and the rotation is written back. With no matching entry, the result is exit code `3`, the reason `no_stored_token`, and a list of the URLs that do have entries. The flag is `--use-stored-auth`.

```bash
mcp-inspector --cli --transport http --server-url https://api.example/mcp \
  --use-stored-auth --method tools/list
```